On an aging laptop, a graduate student in linguistics wants to add long-term memory to Claude, but he has never run containers or administered a database server and doesn't want to learn either during thesis season. His question is how much infrastructure a memory tool would force on him.

With Perseus Vault, a memory plugin on the Claude marketplace, the answer is very little. It ships as a single Rust binary, meaning one compiled program, with an SQLite database embedded in it. Because the database comes built in, he needs no Docker, no Postgres and no cloud. The listing for Perseus Vault sums this up by calling it local-first with zero cloud dependencies, so he has no hosted service to set up before it can store anything.